**To count the errors after running `recalc.py` from Anthropic's xlsx skill, I just count the cells listed in the summary, yes?**

No, that list can be cut short. The xlsx skill's recalculation script (anthropics/skills repository) returns JSON with `status`, which is `success` or `errors_found`, along with `total_formulas`, `total_errors` and an `error_summary`. The summary names at most 100 cells per error type, and `locations_truncated` says how many locations were withheld. The skill's guidance is to "trust `total_errors`, not the length of the list." After reading the report, Claude is told to fix the cells it names and run the script again.